To avoid writing a tool loop by hand when calling Claude from PHP, use the beta tool runner in Anthropic's PHP SDK, reached through `$client->beta->messages->toolRunner()`. For structured output, the SDK's helpers take the form of `StructuredOutputModel` classes. A developer looking for the Agent SDK will not find it in PHP. One platform limit applies through at least SDK 1.22.0: the Amazon Bedrock client (`MantleClient`) and the Microsoft Foundry client (`Foundry\Client`) support neither helper.